The web version of Claude for Education is available at claude.ai. A student with a university-sponsored account visits that address in any web browser and signs in with their university email. Both desktop browsers and mobile browsers work. The browser is one of three ways to reach Claude on this plan, alongside the desktop application for macOS or Windows and the mobile apps for iOS and Android.